An administrator runs several older Model Context Protocol (MCP) servers whose dropdown-style questions keep friendly labels in a separate list. He hears that this style is non-standard and fears the questions will break.

Those labels use `enumNames` in elicitation, MCP's feature for requesting user input. SEP-1330, created 2025-08-11, kept them through `LegacyEnumSchema`, which preserves backwards compatibility during the migration period:

```typescript
export interface LegacyEnumSchema {
  type: "string";
  title?: string;
  description?: string;
  enum: string[];
  enumNames?: string[];
}
```

Under the proposal, existing implementations using `enumNames` continue to work until a protocol-wide deprecation strategy is implemented and this schema is removed. The support is temporary, and the recommended replacement is `TitledSingleSelectEnumSchema`, which uses `oneOf` with `const` and `title`. Since SEP-1330 is Final and omits later changes, he follows the current MCP specification and its changelog.